Adaptive thinking fits two kinds of workload especially well on Claude Platform. The first is mixed traffic, in which hard requests arrive alongside routine ones. The second is agent work, where one step may need reasoning and the next may not. In both cases the feature helps because Claude determines separately for each request whether to think and for how long.